**Noticing that a transcript was never saved**

A university administrator runs nightly agent jobs on a shared server where every account has a storage limit. One morning a job's conversation record was missing, and he now compares file sizes by hand after each run.

The Claude Agent SDK for TypeScript reports this condition itself. Version 0.3.317 added a system message called `session_writes_lost`. It is sent after the last result when a full disk or a disk quota kept the Claude Code CLI from saving the session transcript or `~/.claude.json`. His job should therefore keep reading the message stream past the final result.

Version 0.3.319 narrowed the behavior: the message is sent only when the CLI exits 0. A run that ends on an error result gets only the stderr line. To catch both cases, he watches for `session_writes_lost` on clean exits and captures stderr for failed runs.